Halfway through checking opening hours on museum websites, a city-guide app gets its follow-up request refused by the Claude API. Its code filters Claude's calls against a list of supported operations and silently discards anything else.

With the browser use tool (`browser_toolset_20260801`), the application runs each call in its own browser, and every `tool_use` block needs a matching `tool_result`. The API rejects the next request if any call has none. That covers a member tool the application's executor never implemented and one the application disabled: both get an error result instead of being dropped. If this app had no handler for `key`, it would send:

```json
{
  "type": "tool_result",
  "tool_use_id": "toolu_01FkP8rTz6uYh2mNq4LsXw7v",
  "toolset_name": "browser",
  "content": "Error: Unknown or unimplemented member: key",
  "is_error": true
}
```

Any later calls in that turn are skipped and answered with `is_error: true` and `Not executed: an earlier action in this turn failed.`